Before resuming a paused Claude turn, a developer may need several answers: whether a field may differ from the earlier request, how long the token lasts, how large it is, and which stops produce no token at all. These questions are governed by the requests and limits of Resumable Messages, which Anthropic documents in a reference page devoted to them. The feature is a beta of the Claude Messages API (header `resumption-2026-10-08`) in which a paused response can return a token for resuming its turn.